Testing reworded guidance for a team's Slack tools requires a fresh Claude Tag session, since one that was open at the time of the update never gets the new text. There's also a condition on the wording itself. What the request sends to a Bundle (the named set of access that holds the tools and the guidance) must satisfy the rules for Bundle instructions. Both points concern the Claude Tag API, a beta that only Claude Enterprise organizations can use.